A desk agent task that took a median 6.2s and cost $0.0377 on standard Opus 5.5 at medium effort took 2.8s and cost $0.0766 after one change, according to the Claude Cookbook's latency eval published November 2, 2026. The pattern repeated at low and high effort: p50 (median) and p90 (90th percentile) latency dropped between 53% and 59%, spending per task roughly doubled, and accuracy showed no significant shift. The change was switching the Claude API calls to fast mode, which serves Opus 5.5 with faster inference.